`stop_reason: "refusal"` is the Messages API signal for a refusal: a 200 response whose `stop_reason` is that string. Claude Managed Agents moves the signal one level down, into `stop_reason.type` and `stop_details.type`, and either one equal to `refusal` counts. Two Python helpers show the contrast:

```python
def refused_on_messages_api(stop_reason):
    return stop_reason == "refusal"

def refused_in_managed_agents(stop_reason, stop_details):
    return stop_reason["type"] == "refusal" or (
        stop_details is not None and stop_details["type"] == "refusal"
    )
```